After a bad night, an operations engineer at a recruiting firm finds a pile of failed interview-booking messages set aside from the main queue. How should she send them through again?

Those messages sit in a dead letter queue (DLQ), and the Zoom plugin's reference "Distributed Meeting Creation and Event Processing with Fallbacks" (in anthropics/knowledge-work-plugins on GitHub) gives an example replay worker named `replayDlq`:

```ts
const failed = await dlq.receiveBatch(100);
for (const msg of failed) {
  await dlq.moveBack(topic, { ...msg, replayedAt: Date.now() });
  await dlq.ack(msg);
}
```

The worker receives a batch of up to 100 failed messages. For each one, it first moves a copy back to the topic with a `replayedAt` timestamp added, and only then acknowledges the original with `dlq.ack(msg)`. The `topic` parameter defaults to `'meeting.create.delayed'`, the same topic where the example create command queues work in degraded mode.